**Decision guide: two choices for teams building agent tooling, drawn from Cresta's Conductor**

**Does Cresta's case apply to you?** Anthropic's October 5, 2026 article on Conductor, Cresta's agent builder on the Claude Agent SDK, offered Cresta's approach as a useful reference point for any team whose product deploys custom agents faster than its engineers can build them by hand. It added that with agents, and with meta-agents (agents that build other agents), the work that follows the initial build is often the hardest part.

The Cresta team lists four best practices: dogfooding your products, focusing on your unique advantages, deciding which parts of the agent must be deterministic, and accepting that reaching production is the easy part. Two of them are design choices.

**Choice 1: build it, or take it off the shelf?**
- If it depends on expertise only you have, build it. For Cresta, that meant its conversation data and its understanding of customer experience.
- If an existing foundation provides it, use that. Cresta relied on the Claude Agent SDK as a general-purpose harness for gathering context, calling tools, and writing and running code.
- Hold the line. Cresta declined to build anything that belonged on the other side of it.

**Choice 2: deterministic or flexible?**
- If a workflow is enterprise-critical and can never go wrong, harden it with explicit rules.
- Otherwise, leave it flexible. The Cresta team cautions that without this you won't get the interactive agentic experience you are aiming for.

Renjie Li, Engineering Lead for Cresta Conductor, described the risk of overdoing it: "You don't want to go too deterministic, otherwise you create a giant decision tree trying to map out every possible branch…"